Before a study can go ahead on a generated protocol, several parties must act. A biostatistician reviews it and validates the sample size, the FDA is met in a Pre-Submission meeting, and an IRB reviews and approves it. Clinical experts and regulatory consultants are engaged, the protocol and informed consent get legal review, and site investigators review it and give input. The sponsor also completes every item marked [TBD]. The clinical-trial-protocol skill, published in the anthropics/healthcare repository on GitHub, marks all of these as required in its disclaimers.